**Getting a Slack channel to stop showing the legacy bot notice**

To make Claude do tasks again in a channel where it only reports that the legacy Claude in Slack bot is retired, an admin goes to `claude.ai/admin-settings/claude-tag` and opens the **Advanced** tab, first on the channel's page and then on the page for its workspace. Choosing **Inherit** isn't enough by itself, since it helps only if the workspace or the **Slack** page above it is on **New**. The direct fix is switching **Claude Tag version** to **New**.